**I'm writing a switch over artifact comment events in Claude's Compliance API. What is the full set of actions to handle?**

On the `claude_artifact_commented` activity returned by `GET /v1/compliance/activities`, the `comment_action` field takes one of 15 values:

```
"activate_thread", "asked_resolve", "create_thread", "deactivate_thread",
"delete_comment", "delete_thread", "edit_comment", "move_thread",
"reopen", "reply", "resolve", "send_to_claude", "session_resolve",
"unsend_to_claude", "unspecified"
```

The recorded actions include starting a thread, replying to one, resolving, reopening or deleting a thread, granting or revoking a thread's Claude activation, an author rewriting a comment, sending an existing comment to Claude or withdrawing it, and a Claude session resolving a thread. Remember a branch for "unspecified".